# Workspaces and MCP tunnels: two symptoms compared

MCP tunnels on Claude Platform are a research preview that you request through https://claude.com/form/mcp-tunnels. Once you have access, the workspace a tunnel was created in matters at two separate moments, and each has a second possible cause that is easy to confuse with the first.

## At install time: `403` from the Tunnels API

The setup component, which is a Helm Job or the Compose `setup` service, trades an OIDC JWT for access through your federation rule. First establish whether that exchange worked. If it did not, examine the usual Workload Identity Federation failure modes: subject, audience, issuer, JWKS and lifetime.

A `403` that follows a successful exchange points elsewhere:

- **Workspace cause:** the service account on the rule is not a member of the tunnel's workspace.
- **Other cause:** `workspace:manage_tunnels` is absent from the rule's scope.

Set the scope and add the service account to the workspace.

## At session time: the tunnel is absent from the picker

The agent MCP server picker shows a filtered list.

- **Workspace cause:** the session is open in a different workspace from the tunnel. Open it in the workspace where the tunnel was created.
- **Other cause:** the tunnel has no active certificate, and at least one is required for it to be listed. Register a CA certificate.

The first symptom concerns a service account's membership and scope. The second concerns where a session is opened and whether a certificate is active.